Up to 1,000 agents and roughly one day of running time: those are the default bounds on a single dynamic workflow run in self-hosted Claude Managed Agents. Dynamic workflows are in beta and let an agent script the launch of many agents. The control to use for limiting what such a run costs is the session budget, which clients should set on each session whose agent has workflows. Its amount is in cents, which makes "500" equal to $5.